**Q: I've got two lists of Claude Enterprise members, "almost at cap" and "spend jumped." Are there separate endpoints for fixing each?**

One call covers both. `POST /v1/organizations/spend_limits` in the Spend Limits API sets a per-user override, so it can raise the cap for someone near their limit or adjust it for someone whose spend jumped. In Python:

```python
client = anthropic.Anthropic()

spend_limit = client.beta.organization.spend_limits.set(
    scope={"type": "user", "user_id": "user_01JkLmNoPq"}, amount="75000"
)
```

It requires `write:spend_limits`, accepts only `scope.type: "user"`, and overwrites any existing limit for that user and period. The amount is in minor units, such as cents. Changing the cap isn't the only option: you can contact a member on either list, and for someone near their limit you can approve their pending increase request if one exists.